The `/code-review` findings list was restyled in version 0.3.347 of the Claude Agent SDK for TypeScript. It stopped saying Important and stopped using emoji. The rule for reading it became one of exceptions: a finding counts as important unless it carries one of three labels, which are Nit, Pre-existing and Ungraded.